**A ferry app stores a fixed token and wonders how long it can**

A ferry timetable app's C# code saves a port authority's long-lived token as a `static_bearer` vault credential. The code runs in a `limited` cloud sandbox on Claude Managed Agents (beta) and currently succeeds.

It is headed for a 403. From such a sandbox, that error covers creating an `mcp_oauth` or `static_bearer` credential with no `refresh` block, creating an `environment_variable` credential, and updating the `auth` of any of them. C# and Go spell those fields `Refresh` and `Auth`.

Timing depends on who owns the key. With another organization's key, the 403 reaches sandboxes in stages from December 14, 2026. With the session's organization's key, it starts at a later date. Either way, the developer should move the credential call out of the sandbox while it still works.